Projections in a financial model should come only after the estimates have been reconciled to the figures that the company reported, and this holds for every update. Non-recurring items are also to be noted, together with whether the estimates are on a GAAP (generally accepted accounting principles) basis or an adjusted one. Both instructions are given to Claude among the important notes of the model-update skill, which Anthropic publishes in its GitHub repository anthropics/financial-services.